Clicking a save button felt too quiet to the operations manager of a restaurant inventory tool. He had picked the company's Amazon S3 bucket for a Claude workspace and wanted visible proof before letting real orders flow.

He is using customer-owned storage in Enterprise Frontier Safeguards (EFS), which is in beta. Saving such a workspace in the Claude Console turns Anthropic Human Review off, and that can take up to 2 hours. To check that the save worked, he opens the workspace's side panel on the **Workspaces** page and looks for **Case review by** to read **My organization**.

If it reads anything else, he opens the workspace on the **Data retention** page and clicks **Save** again, even with nothing changed. If he can't do that, or the field still doesn't read **My organization**, he contacts his Anthropic account team before sending real traffic.